**Q: Can the judge in /math-proof:siege wrap things up in round 2 if it thinks the problem is done?**

Under the default settings, only on one condition. In the siege skill of the math-proof plugin for Claude Code, the judge (the subagent that keeps a ledger of claims marked PROVED, REFUTED or OPEN) may conclude freely from round MIN_ROUNDS on, and MIN_ROUNDS defaults to 4. Before that round it may conclude only with an audited chain in the ledger: a complete written proof or disproof of the goal must have passed a line-by-line check by two more workers. The judge's opinion does not settle whether the condition is met; the bookkeeping script, scripts/ledger.py, decides.